**Q: I've just connected Zoho Books. Am I right that I'll still have to export a couple of things by hand for the month-end close?**

Yes. In the month-end-prep skill of Anthropic's Small Business plugin, the P&L (profit and loss statement) and the bank statement come as exports when Zoho Books is the ledger. The skill lists three gaps for Zoho Books: no bill object, no bank-transaction feed and no report endpoints. What Zoho Books does supply directly is invoices, expenses, purchase orders, customer payments, and bank and cash balances with an uncategorised count for each account. The mapping for this ledger is in the skill's reference file `zoho-books-reconcile.md`.